Zero data retention, abbreviated ZDR, is an eligibility status that Claude Platform lists for its features. Among the eligible ones is the beta Messages API option that streams brief progress lines while Claude reasons, although Covered Models are subject to restrictions. That option is thinking titles, requested on a streamed call through `display: "titles"`.